**Q: Separate handlers for past events vs. live events? Managed Agents, C# SDK.**

The same type patterns work for both. Items from a session's event history expose a `.Value` whose types match those of the events on the live stream, so code that matches on `e.Value` also matches on history items:

```csharp
await foreach (var item in (await client.Beta.Sessions.Events.List(session.ID)).Paginate())
{
    if (item.Value is BetaManagedAgentsAgentCustomToolUseEvent call)
        Console.WriteLine($"{call.ID} {call.Name}");
}
```

These beta types are in `Anthropic.Models.Beta.Sessions.Events`. Matching types doesn't mean you should replay the history through code that executes tools. After a reconnect, decide from the entire history which calls are still waiting, and never start a call for a second time.